**Q: Which hosts can I allow on a Google Cloud connection in Claude Tag? Only googleapis.com?**

Slightly more than that. On a Google Cloud identity in Claude Tag's federated agent access, the **Allowed Google hosts** field accepts three kinds of host:

* `googleapis.com` itself.
* A subdomain of `googleapis.com`, such as `bigquery.googleapis.com` or `storage.googleapis.com`.
* A subdomain of `clients6.google.com`.

The two domains are treated differently. The bare domain is accepted for `googleapis.com`, while for `clients6.google.com` the rule covers subdomains. A host outside those three kinds, such as your own company's domain, doesn't fit this field.